After upgrading his Tier 1 MCP SDK for .NET, a backend developer sees an API he uses flagged `[Obsolete]`. His service still targets an older specification revision in which the feature was fully supported, so he suspects a bug.

It is intended behavior under SEP-2596, the Model Context Protocol feature lifecycle policy (created 2026-04-17, Final). Once a revision that deprecates a feature is released as Current, Tier 1 SDKs (the tier defined in SEP-1730) must mark the matching API deprecated in their next release. The marker attaches to the SDK's API surface and does not depend on which revision a consumer targets. Showing it to people on earlier revisions is a deliberate forward signal.

He can read the deprecation SEP for the migration path and plan ahead. How long the SDK keeps the feature for older revisions depends on its own revision-support policy.